Does adding your own encryption key and turning off Anthropic Human Review make a workspace Zero Data Retention (ZDR)? It does not while the workspace remains on Anthropic-managed storage, since Anthropic still holds its Sealed Safety Data (prompts, responses, and model reasoning in encrypted form). The setup also doesn't count as Enterprise Frontier Safeguards (EFS, in beta). These features, a customer-managed key (CMEK) and, on Claude Platform, the option to disable review by Anthropic's team, are offered to EFS-eligible workspaces under the name Enterprise Data Controls.